Bringing AI to life sciences at scale is what Veeva says it can do by combining four things: its own applications, its data, its domain expertise and Anthropic's Claude. The company's testimonial on Anthropic's life sciences page labels the result "industry-specific agentic AI." The name that Veeva gives to this offering is Veeva AI.